**Big monitor, Claude computer use. Can I hand back raw full-size captures?**

Only when they already fit the model's image limits. For the computer use and browser use toolsets, the Claude API doesn't resize screenshots or zoom images that you return in a `tool_result` (the block that carries your tool's output back to Claude). One that exceeds the model's limits draws a validation error, unlike an ordinary oversized image, which is resized by default.

Your application therefore has a job on each side of the call. Before returning a capture, resize it to fit the model's limits. After Claude replies with coordinates, scale them from the resized capture back up to the screen's dimensions before you act. Zoom images need the same treatment as full screenshots.